Working with Claude on shared workspaces and long-running tasks can involve artifacts that are live, and Claude Cowork supports them under the name live artifacts. A person who hears the term and wonders whether it applies to Cowork can take the answer as yes. The Claude Help Center has an article devoted to using them there.